**Q: Half my team speaks Polish and a few speak Swahili. Is voice input on Claude whiteboards English only?**

No, both Polish and Swahili are supported. Dictation in Claude Whiteboards (in beta) follows your browser's language, so that setting determines which language is used.

Dictation works in Amharic, Chinese (Simplified), Czech, Danish, Dutch, English, French, German, Greek, Hebrew, Hindi, Indonesian, Italian, Japanese, Korean, Norwegian, Polish, Portuguese, Russian, Spanish, Swahili, Swedish, Thai, Turkish, and Ukrainian.

To dictate, select the microphone next to the send button in the chat box.